`chatTabEnabled` and `chatAdvancedFileAnalysisEnabled`, two keys for third-party (3P) deployments of Claude Desktop, lost their Beta designation in v1.21459.0 (2026-07-14). The features they correspond to, the Chat tab and advanced file analysis, became generally available. Availability itself was unchanged by the release, and both features remain opt-in.